A tenth-grade teacher usually opens class with a debate, and he finds that students adopt the loudest opinion before forming their own. Anthropic's `k12-lesson-plan-creation` skill orders a high school ELA lesson differently. Its typical arc for grades 9–12, a band named "Rhetorical Sophistication and Sustained Argument," is scaled to the teacher's request and runs Launch → Close Reading → Academic Discussion → Craft & Language → Writing Task → Formative Check.

The Launch is a precise, genuinely arguable question that students write on independently, with no discussion yet. Talk waits until Academic Discussion, after Close Reading. That early writing gives each student an opening argument, and in the Formative Check they assess it themselves by answering: "what evidence would you add or revise?"